On 2025-08-01, the email-agent demo in anthropics/claude-agent-sdk-demos reached version 1.0.0, and that version was its initial release. Anyone tracing the demo back to its starting point arrives at that date and number. What shipped was a script for searching email through the IMAP mail protocol, and the release called it the Email IMAP Search Script.